Intercompany is due the same day every close, and a close manager named Ingrid relies on a calendar reminder to check whether new exports have arrived and start the reconciliation herself. On busy mornings the reminder gets dismissed.

A scheduled task in Claude Cowork replaces the reminder. She types /schedule in the prompt, or opens Scheduled in the Cowork sidebar, and her customized skill then runs against the newest exports automatically. With /journal-entry, the Finance plugin skill she has tailored to her standards, the request looks like this:

```
/schedule Every Monday at 9am, if new subledger exports are in FY26-Close/Intercompany, run /journal-entry against them and write the recon workbook and JE draft to that folder.
```

The task shows as active, set for every Monday at 9:00am. It sorts the breaks and writes the journal entry (JE) draft to the close folder.